**The text block that follows an image block**

A text block, `{"type": "text", "text": ...}`, carries the question in a Claude vision request. In Anthropic's Python examples for the Claude API it is a separate item in the same user message as the picture and comes after the image block. That layout is identical whether the image `source` is base64 data or a URL.

```python
import base64

with open("image.png", "rb") as f:
    image_data = base64.standard_b64encode(f.read()).decode("utf-8")

message = {
    "role": "user",
    "content": [
        {"type": "image", "source": {"type": "base64", "media_type": "image/png", "data": image_data}},
        {"type": "text", "text": "What's in this image?"}
    ]
}
```